**Q: My understanding is that anthropic-sdk-python code can trust its type annotations and needn't tolerate values they forbid. Is that correct?**

That is correct, with one exception. The CLAUDE.md guide in Anthropic's `anthropics/anthropic-sdk-python` repository tells contributors to assume that callers use a type checker, so runtime validation should not be scattered around the code. It also says not to quietly coerce a value the types already forbid. Its example is reading an explicit `None` as "unset" for a parameter whose type doesn't allow `None`, and its advice is to drop that workaround.

The exception concerns security. Where a wrong value would be a security problem, the code should validate explicitly and reject anything unknown.